**My script copies Compliance API activities into our warehouse and writes `last_id` to disk the moment each response arrives. It crashed mid-insert and now there's a gap. What order should these steps be in?**

Store first, then move the cursor. Saving `last_id` early left it pointing past rows that were never written. An Activity Feed backfill, a loop that pages through older activities, should run like this:

1. Begin at your stored cursor, or omit `after_id` to start from the beginning.
2. Store the page's `data`, and only then request `after_id=<last_id>`.
3. Repeat until `has_more` is `false`.
4. Persist the final `last_id` once every page it covers is stored.

A cursor from a successfully returned page stays valid, so rerunning from the earlier one is safe.